**A successful response proves less than it seems**

Getting a normal reply after altering conversation history does not show that the returned thinking blocks were still valid. On Claude models with preserved thinking, a request whose earlier content changed gets a 400 error in some cases and no error in others, depending on the model. An error handler alone therefore covers only one of the possibilities, and careful code plans for the silent case as well. The Claude API test behind both outcomes is the prefix check.